Some trademarks fail because of what they are, whatever else is already registered: the term may be generic, descriptive, deceptive or geographic, it may be a surname, it may suggest a false connection, contain prohibited matter, or be functional. These eight intrinsic bars are what the knockout check screens for in `clearance`, the trademark first-pass skill of the `ip-legal` plugin in Anthropic's GitHub repository anthropics/claude-for-legal.